# Sizing exercise: three services, one move to Claude Fable 5.2

A team lead has to estimate the work of moving three services from Claude Fable 5.1 to Claude Fable 5.2. The estimate differs per service because four of the five review items are conditional. They apply when your code builds the `messages` array itself, when a router or fallback moves conversations between models, when you use `computer_20251124` outside Amazon Bedrock, or when the advisor tool has a Claude Fable 5.2 executor. Rerunning evals applies regardless.

| Service | Setup | Review work |
| --- | --- | --- |
| Research agent | Claude Agent SDK builds requests; one model; no computer use or advisor | Evals |
| Chat backend | Own `messages` array on the Claude API; one model; no tools | History test, evals |
| Form-filling bot | Own `messages` array; `computer_20251124` on Amazon Bedrock; one model; no advisor | History test, evals |

**History test.** Claude Fable 5.2 returns a 400 error when content before a thinking block has changed, a test called the prefix check. The two services that construct `messages` themselves run the test in the prefix check section of the Claude Fable 5.2 and Claude Mythos 5.2 migration guide to see whether they edit history.

**Computer use.** The bot escapes this item because of where it runs. On Amazon Bedrock, `computer_20251124` causes no 400 error with Claude Fable 5.2. If the bot ran on any other platform, it would need `computer_toolset_20260801`.

**Evals.** All three services get a fresh eval run as the last step. Each run includes an effort sweep, meaning a comparison across levels of the effort parameter, which sets thinking depth. The first level tested is Claude Fable 5.2's default, `high`.